`external_key_id`, the Workspace field in the Claude API's beta Create Workspace endpoint that references a customer-managed encryption key (CMEK) configuration, is write-once. After a key has been attached to a Workspace, it cannot be detached and it cannot be replaced with another. Rotating key material is still possible: rotate the underlying key on your cloud KMS, and the Workspace's `external_key_id` keeps the same value as before.